**The Clinical Trials Connector for Claude: an overview**

The Clinical Trials Connector gives Claude access to data from ClinicalTrials.gov. In the Claude marketplace on claude.com it appears under the shorter title "Clinical Trials", with the one-line summary "Access ClinicalTrials.gov data" and an "Add to Claude" link.

The marketplace listing describes ClinicalTrials.gov as "the NIH/NLM registry of FDA-regulated clinical studies conducted worldwide." That description makes three points about the data. It is a registry, and the listing attributes it to NIH/NLM. The clinical studies in it are FDA-regulated. The studies are conducted around the world, so the description is not limited to a single country.

The connector provides six tools, and their names fall into three groups by the verb they begin with. Four names start with "search":

- `search_trials`
- `search_by_eligibility`
- `search_by_sponsor`
- `search_investigators`

One name starts with "get", `get_trial_details`, and one starts with "analyze", `analyze_endpoints`.

Taken together, the six names refer to trials, eligibility, sponsors, investigators, trial details and endpoints. Two of the four search tools use the pattern `search_by_` followed by a criterion, namely eligibility or sponsor. The other two put the thing named directly after `search_`, namely trials or investigators.